**"We disabled the account, so why might they still be in Claude?"**

Switching off someone's identity provider account might leave their existing Claude Enterprise sessions running. Two sign-outs should therefore come before it: the identity provider first, Claude second. Only then take the lasting measure, which is either removing the member or disabling the account, the latter being an option when your organization requires single sign-on. For the Claude step, the Admin API offers a beta operation that signs a member out everywhere.